**Q: Our trial has more than one primary endpoint, plus a few secondary ones we want to test formally. How does Anthropic's clinical-trial-protocol skill handle that in the hypotheses?**

Both cases are covered in protocol Section 9.1, Statistical Hypotheses, as the skill in the anthropics/life-sciences repository has Claude draft it. With multiple primary endpoints, the protocol states hypotheses for each one and specifies a multiplicity adjustment. For key secondary endpoints, the instruction applies when formal testing is planned. In that case the protocol states their hypotheses and specifies whether testing them is conditional on the primary endpoint being significant.